**What kind of "downstream effects" does Legal Builder Hub's customize skill explain before I confirm a change? Examples would help.**

The `customize` skill in Anthropic's Legal Builder Hub plugin supplies three sample explanations for Claude to give. For a newly watched registry (a place the hub pulls community skills from), `/registry-browser` will search it alongside the existing ones, and `/auto-updater` will check it on its next run. For moving QA strictness from strict to middle, the wording is: "`/skills-qa` will report the same findings but not block install on the medium band unless you confirm." For switching auto-update from on to off, the hub will prompt you before applying updates instead of applying them automatically.